**I've fine-tuned models before and spent weeks writing examples. How does Amazon Bedrock Model Distillation differ from that workflow?**

Anthropic's December 3, 2024 announcement drew exactly that contrast. Traditional fine-tuning, it said, requires developers to manually craft training examples and continuously adjust parameters, whereas Amazon Bedrock Model Distillation automates the entire process in three steps:

1. It generates synthetic training data from Claude 3.5 Sonnet.
2. It trains and evaluates Claude 3 Haiku.
3. It hosts the final distilled model for inference.

Claude 3.5 Sonnet acts as the "teacher" supplying knowledge, and Claude 3 Haiku is the "student" receiving it. The feature was in preview at the time.